A chat history that grows turn by turn is easiest to cache when the API positions the breakpoint itself. In the Python SDK for the Claude Messages API, one top-level field does this:

```python
client = anthropic.Anthropic()

response = client.messages.create(
    model="claude-opus-5-6",
    max_tokens=1024,
    cache_control={"type": "ephemeral"},
    system="You are a patient tutor for introductory chemistry.",
    messages=[{"role": "user", "content": "Explain covalent bonds."}],
)
```

This mode of prompt caching is automatic caching, the suggested first choice for multi-turn conversations. When parts of a prompt change on different schedules and must be cached as distinct sections, switch to explicit breakpoints on content blocks.